When a portfolio's returns are set against a benchmark in a client performance report, the benchmark should come from the investment policy statement (IPS). Choosing whichever benchmark looks best is ruled out. Claude is given this instruction, along with the statement that benchmark selection matters, in the important notes of client-report, a skill in Anthropic's anthropics/financial-services repository.